`connector_file_downloads_enabled`, `connector_file_uploads_enabled` and `connector_requests_enabled` are Boolean settings in the response of the Compliance API's `GET /v1/compliance/organizations/{organization_id}/settings`. The first reports whether members can get files from connectors, and the second whether they can send files to connectors. The third, which matches the admin setting "Let members request connectors", reports whether members can ask for connectors that their organization does not have.